# How to give every Claude Code user a shared remote MCP server

Use the `managedMcpServers` managed setting when everyone should receive the organization's remote MCP servers and still keep the ones they add themselves. It does not take exclusive control of MCP.

**1. Confirm client versions.** Claude Code v2.1.259 or later is required. Older clients ignore the key.

**2. Pick a delivery channel.** Any of these managed settings sources can carry the key: server-managed settings, a Claude apps gateway policy, an MDM profile or registry policy, or `managed-settings.json`.

**3. Write the entries.** The value is an object whose keys are server names. Each entry is shaped like an HTTP or SSE server in a project `.mcp.json` file, and may include `headers` and `oauth`.

```json
{
  "managedMcpServers": {
    "search": {
      "type": "http",
      "url": "https://search.example.com/mcp"
    },
    "records": {
      "type": "http",
      "url": "https://records.example.com/mcp",
      "headers": {
        "X-Records-Key": "key-issued-for-all-claude-code-users"
      }
    }
  }
}
```

Set `type` to `http` or `sse`; `streamable-http` also works as another name for `http`. Give every entry an `https://` URL, since plain `http://` is refused even for `localhost`.

**4. Decide on authentication.** Above, each user signs in to `search` with OAuth, while `records` sends an organization-issued header. A header value is readable by anyone who can read the machine's managed settings, the user included. Use a credential issued for that whole audience, or omit `headers` and rely on OAuth.

**5. Tell users what to expect.** The servers appear in `/mcp` under **Managed MCPs**, where a user can switch one off for themselves. Editing and removal aren't possible: `claude mcp remove` reports that the organization provides the server. Unless `managed-mcp.json` is also deployed, a user's own entry with the same name is saved but unused while yours is present.